**Archiving an environment from the shell with an Anthropic API key**

With an API key in `ANTHROPIC_API_KEY` and an environment ID in `ENVIRONMENT_ID`, one command archives the environment directly on Anthropic's API host:

```bash
curl https://api.anthropic.com/v1/environments/$ENVIRONMENT_ID/archive \
    -X POST \
    -H 'Content-Length: 0' \
    -H 'anthropic-version: 2026-10-21' \
    -H 'anthropic-beta: managed-agents-2026-04-01' \
    -H "Authorization: Bearer $ANTHROPIC_API_KEY"
```

Four headers are sent: an empty content length, the API version, the beta name and the authorization. This is the Claude API's beta Archive Environment endpoint, which returns a `BetaEnvironment` object and makes the environment unavailable for new sessions.